A support-tooling engineer at a hardware shop wants a troubleshooting helper that hands back something her code can inspect, rather than a paragraph of prose passed along by another agent. She looks for a worked case of that conversion.

The support-desk example in the GitHub repository anthropics/single-agent-loop-kit has one. In its "as-tool" example run, the variant called v1 made exactly one change: the `diagnostics` subagent stopped being a delegate and was called as a tool named `diagnose_device`, which returns a structured result that is checked before it is used. That move is step 4 of the single-agent-loop skill. Because v1 changed only this one thing, it can be set beside the baseline and the effect of the tool call read in isolation.